**Q: A coworker's Claude Code says "This session names claude.ai Project ... for usage reports" when it starts. Mine shows nothing. What should I look at?**

A missing line in an interactive session means either the session can't send a Project or nothing names one. Check three things:

1. **Version.** The `attributionProject` setting needs Claude Code v2.1.305 or later.
2. **Requirements for sending the Project.** You need a claude.ai account sign-in, the Anthropic API used directly, a session that isn't a cloud session, and `CLAUDE_CODE_ATTRIBUTION_HEADER` not set to `0`.
3. **Sources.** One of them must hold a non-empty value, such as `CLAUDE_CODE_ATTRIBUTION_PROJECT`, `attributionProject` in a settings file, or your organization's default from `attributionProjectPolicy`.

The line never appears in `claude -p` or SDK runs.